A video editor wants to think out loud with Claude while her hands stay on the timeline in her editing software. Typing would mean switching windows constantly.

A voice call in Claude Duet for Mac suits this. She chooses "Talk with Claude" or presses Control-Command-T. The call keeps listening while she uses other apps, for up to an hour, and it continues after she minimizes or closes the window or hides the app. It ends sooner if nobody speaks, and locking the Mac or putting it to sleep ends it.

Closing the window therefore doesn't hang up. What's said on a call, including by people nearby, can be saved in the chat, so she lets the colleague at the next desk know before she starts.